**If I swap the `agent` setting mid-session, do I get the whole agent, meaning its model, hooks and prompt, or only part of it?**

You get all three. In the TypeScript Agent SDK, passing `agent` to the `Query` method `applyFlagSettings()` (streaming input mode only) takes effect on the next turn. That agent's model override and hooks apply on the next turn, and so does its system prompt.

```typescript
const q = query({ prompt: messageStream });
await q.applyFlagSettings({ agent: "reviewer" });
```

One exception concerns the prompt. In a session that reuses a recorded system prompt, the new agent's system prompt applies once the session is compacted. In that kind of session, the model override and hooks can be active before the agent's system prompt is.